Better product descriptions and FAQs (frequently asked questions) can be built from the comments buyers leave in Etsy reviews. For a seller with that goal, the Claude marketplace plugin Review Replies for Etsy offers a skill that improves a listing by borrowing buyers' own words, fixing facts that are unclear and answering the questions that come up often. The skill is called use-reviews-in-listing.